**Decision guide: `auto`, `tool` or `any` for `tool_choice` in the Claude API**

Start with the model. The two forced modes, `tool` and `any`, work on Claude Haiku 5.5, while Claude Opus 5.5, Claude Sonnet 5.5 and Claude Fable 5.1 answer either one with a 400 error. On those three models, use `{"type": "auto"}` with an explicit instruction naming the tool, add `"strict": true` to the tool definition, or use structured outputs (`output_config.format`).

On a model that accepts forcing, ask what every request needs.

**Claude may or may not need a tool.** Use `{"type": "auto"}`, the default, which leaves the decision to Claude.

**One particular tool must run on each request.** Use type `tool` and name the tool, as in `{"type": "tool", "name": "print_sentiment_scores"}`; the `name` cannot be omitted. A tweet analyzer in the Claude Cookbook shows why this beats `auto` here. With a sentiment tool, a calculator and a deliberately bare prompt, `claude-haiku-5-5` under `auto` chatted back about a tweet on a great meal and called the calculator for a tweet about adopting cats. After `print_sentiment_scores` was forced, it called the sentiment tool for both tweets.

**Some tool must run, but Claude should decide which.** Use `{"type": "any"}`. This suits applications where a plain, non-tool reply is never acceptable. An SMS chatbot is the typical case: a text message sent through a tool is its only way of reaching the user.

| Need | `tool_choice` |
|---|---|
| Tools optional | `{"type": "auto"}` |
| A specific tool, always | `{"type": "tool", "name": ...}` |
| A tool, Claude's pick | `{"type": "any"}` |